After a merger, a travel-itinerary company owns two apps: one on Claude Platform and one on Claude Models on Google Cloud (Anthropic managed). A developer sizing buckets for both assumes that the same data lands in each. Under Enterprise Frontier Safeguards (EFS, in beta), that is only partly true of customer-owned storage, meaning a bucket in the company's own cloud account. Sealed Safety Data, the prompts, responses, and model reasoning encrypted in Anthropic's format, must use customer-owned storage on both platforms. The difference is in Transcripts (readable copies of a prompt and response) and Safety Cases (items the team reviews). The Google Cloud app has to store those in its bucket. The Claude Platform app can choose, since customer-owned storage is optional for them there.